**Q: I'm laying out invoice line items with pdf-lib. To move down the page for each new row, I add to y, same as I add to x for each column, right?**

Only x goes up. The PDF skill reference in Anthropic's anthropics/skills repository increases x for each column but decreases y for each new row. Positions near the top are computed from the page height, such as `height - 50` for the title. With `height` from `page.getSize()` and `helveticaFont` an embedded font:

```javascript
const items = [
    ['Item', 'Qty', 'Price', 'Total'],
    ['Widget', '2', '$50', '$100'],
    ['Gadget', '1', '$75', '$75']
];

let yPos = height - 150;
items.forEach(row => {
    let xPos = 50;
    row.forEach(cell => {
        page.drawText(cell, { x: xPos, y: yPos, size: 12, font: helveticaFont });
        xPos += 120;
    });
    yPos -= 25;
});
```

Every cell is a separate `page.drawText` call.